Forty tool definitions and a long house-style system prompt open every request from a theater's stage-lighting assistant. It runs on Claude Sonnet 5, and its developer notices that this fixed opening is sometimes reprocessed after the app turns up how hard Claude works.

On the Claude API, two thinking-related changes can cost the prompt cache its tools and system prompt. One is a change to `thinking.type` or `budget_tokens`, where the result depends on the model and messages miss regardless. The other is a change to top-level effort on Claude Opus 5, Claude Sonnet 5, Claude Fable 5, Claude Mythos 5 and earlier models, which is the case here. On models outside that group, changing top-level effort leaves tools and system prompt cached, although messages can still miss. An appended per-message effort setting keeps all three cached.